**RAG mode in Claude projects**

RAG mode (retrieval-augmented generation) is how a Claude project handles a large knowledge base. Claude enables it automatically when the project's knowledge, meaning its uploaded documents, approaches the context window limit. In this mode Claude searches the project knowledge and pulls in only the material that is relevant. The switch expands the project's capacity by up to 10x while maintaining response quality.